**Q: Where do my logins get handled with Claude Duet? I'd like to know before connecting apps to an agent that runs in the background.**

Anthropic says that logins for Claude Duet run in your own cloud computer, along with approvals and safety checks. The reason it gives is that sensitive details stay private this way. Claude Duet is Anthropic's proactive agent, currently a research preview, and it does its work in the cloud with the apps you connect. Approvals are the points where you give your ok, as when Claude Duet asks you before a sensitive operation like sending a message or paying.